# Code review: a `.claude/launch.json` with two bad addresses

A teammate proposes this preview configuration for the Code tab of Claude Desktop. The file tells Claude how to start or reach the servers shown in the preview.

```json
{
  "version": "0.0.1",
  "configurations": [
    {
      "name": "server",
      "program": "server.js",
      "args": ["--verbose"],
      "port": 4000,
      "url": "http://localhost:4100/admin?tab=users"
    },
    {
      "name": "staging",
      "url": "https://dev:hunter2@staging.example.com"
    }
  ]
}
```

**Keep the launch fields.** `server.js` is a standalone script, so `program` is the right choice over `runtimeExecutable`. It runs `node server.js`, and `args` adds the `--verbose` flag.

**Fix the `server` url.** It breaks three rules. A localhost address (`localhost`, a `*.localhost` subdomain, `127.0.0.1` or `::1`) opens directly, but for security it must be the bare origin. The path `/admin` and the query `?tab=users` have to go, and port 4100 disagrees with the entry's port 4000. Any of these is reported as a configuration error that names the url and shows the fix.

**Reach the admin page another way.** Since the path can't be stored in a localhost `url`, wait for the preview to open and then ask Claude to navigate to `/admin`.

**Fix the `staging` url.** The `https` scheme is valid, since `url` accepts `http` or `https`. The embedded username and password are not allowed and must be removed.

The corrected file:

```json
{
  "version": "0.0.1",
  "configurations": [
    {
      "name": "server",
      "program": "server.js",
      "args": ["--verbose"],
      "port": 4000,
      "url": "http://localhost:4000"
    },
    {
      "name": "staging",
      "url": "https://staging.example.com"
    }
  ]
}
```